**We're adding Zoom Contact Center video to our site. A colleague told me the video client can't be initialized without metadata. Is that so?**

Your colleague is mistaken about the metadata, at least according to the partner-built Zoom plugin for Claude. Its Contact Center web reference, "Web Lifecycle and Event Model", says the Video Client is initialized with an entry identifier and optional metadata, so only the metadata carries the "optional" label.

Initialization is the second of four steps in the Video Client Runtime. You first create the client, then initialize it with the entry identifier and any metadata, then start video. The last step is to handle two events, `video-start` and `video-end`.